A customized `OkHttpClient` can stand in for the default HTTP client of the Anthropic Java SDK, though the SDK's available network options are worth trying first. The setup has three steps:

1. Depend on `anthropic-java-core` in place of `anthropic-java`.
2. Copy the `OkHttpClient` class from `anthropic-java-client-okhttp` into your own code and customize it.
3. Construct `AnthropicClientImpl` or `AnthropicClientAsyncImpl` with the customized client.